**`memory_stores` and its two nested resources**

`memory_stores` is the top of a three-level memory hierarchy in the Claude Managed Agents (beta) SDK. In Python it offers `create`, `retrieve`, `update`, `list`, `delete` and `archive`. One level in, `memory_stores.memories` has the same set minus `archive`. `memory_stores.memory_versions` is narrower still, with `list`, `retrieve` and `redact`, and it has neither delete nor archive. The Go SDK names the three `MemoryStores`, `MemoryStores.Memories` and `MemoryStores.MemoryVersions`.

```python
# Python
client.beta.memory_stores.archive
client.beta.memory_stores.memories.delete
client.beta.memory_stores.memory_versions.redact
```